Planning a cycling holiday takes a tour operator's agent several stages, and the developer guesses the current stage by searching the agent's chat text for words like "hotels". The guess breaks whenever the wording changes.

In Claude Managed Agents, a staged job that executes as a workflow run announces its own progress on the session's event stream, `GET /v1/sessions/{id}/events/stream`:

- `workflow_run.created`: the run was created.
- `workflow_run.status_running` and `workflow_run.status_idle`: the run is running or idle.
- `workflow_run.phase_started` and `workflow_run.phase_ended`: one of its phases began or finished.

A run may also create threads. Each of them is announced by `session.thread_created`, whose `workflow_run_id` holds the id of the run, which lets the itinerary screen group those threads under the right job. On any thread that a workflow run did not create, the field is `null`. These events replace the keyword search.